**Since a cleared reminder renders nothing, surely it can sit between two user messages? It's effectively invisible at that point.**

The model doesn't receive its text, but the placement rules still see it. In the Claude Messages API, a turn-scoped system message (`role: "system"` with `clear_at: "next_user_message"`, in beta with the `mid-conversation-system-clear-at-2026-08-21` header) follows the same placement rules as any system message that carries content, whether it has been cleared or not. A `user` message directly after it returns a 400 error, so an `assistant` turn has to come between them.

This matters most in tool loops. When Claude calls several tools in one round, collect every `tool_result` block in a single user message and append the reminders after that message.